A solo developer built a podcast show-notes writer on the Claude API and judges its output by skimming a few results. There are no quality tests in the repository. She tries a change, sees the notes arrive sooner, and wonders how to record the result.

The claude-api skill's `/claude-api latency-optimize` workflow, which cuts time per completed task, has a rule for projects that lack an eval (a test showing whether answer quality held). Without one, changes are proposals, and their timings are labeled "quality not checked".

She can still keep the timing, but its label has to travel with it. Her note on the change would give the wait before and after in seconds, followed by "quality not checked". The change can be called a win only once an eval for the show notes confirms quality held and a measurement shows the wait fell on this workload.